**Screen sharing is active but a Zoom RTMS app gets none of it**

Asking for video does not bring screen share along, because Zoom RTMS treats the two as separate media. An app in this situation changes `media_type`, the handshake bitmask that selects media: `4` requests only screen share, `5` adds audio to it, and `32` requests all media. The flag that has to be included is DESKSHARE (4), according to the RTMS skill in the partner-built Zoom Plugin for Claude.